In Claude Code, the names of the built-in tools, such as `Bash`, `Edit`, `Read` and `Agent`, are also configuration identifiers. Each name is the exact string that you write in a permission rule, in a subagent's tool list or in a hook matcher. Permission rules in your settings, hooks and subagent tool lists are how you decide which tools Claude can use and when it asks you first.